**Actions auto mode stopped approving in Claude Code 2.1.257**

Cloud metadata-credential fetches, egress evasion and cross-tenant reach lost their automatic approval in Claude Code's auto mode on September 1, 2026. From version 2.1.257, such an action could be auto-approved only where the user's environment marks it as expected. The release grouped these three categories under one new auto mode rule, named Containment Escape.